**Q: Claude Desktop on Windows is warning me about policy. We set per-user values in HKCU and some are being ignored. Cause and fix?**

Machine policy is blocking them. On Windows, `HKLM` holds machine policy and `HKCU` holds per-user policy, and policy in `HKLM` can keep the policy in `HKCU` from applying. Claude Desktop v18.19841.1 (2026-12-01) added a warning for this situation.

To find out which settings are affected, look at the log or the diagnostic report, since both name the settings that aren't applied. For each one that you want in effect, set it in `HKLM` and then restart Claude.